**I was under the impression that the only way to stop Anthropic staff from reviewing flagged cases is to go full EFS and run a bucket. True?**

That isn't the only route. With Enterprise Frontier Safeguards (EFS, in beta), Anthropic Human Review is always off and a bucket of your own is required. On Claude Platform you can also turn off Anthropic Human Review while staying on Anthropic-managed storage, using Enterprise Data Controls. Making that change can turn on Access Transparency. The workspace doesn't become an EFS workspace this way: Anthropic still stores encrypted copies of its prompts and responses, and automated safety monitoring run by Anthropic still checks it. Enterprise Data Controls comes with accepting the EFS and Enterprise Data Controls terms.